A non-lawyer meeting an attorney ahead of a termination can raise four points: whether the termination is clean, whether more documentation should come first, whether the release needs specific language, and whether decisional units (relevant to group-termination release rules) need to be staggered. Anthropic's employment-legal plugin suggests these under "What to ask the attorney", the final item of the brief that the `termination-review` skill in the claude-for-legal repository gives users who have not yet had attorney review.